**Leaving out an optional mirrored argument in MCP**

An MCP tool call over Streamable HTTP that skips an optional `priority` argument, or sets it to `null`, goes out with no `Mcp-Param-Priority` header, and the server must not look for one. Omission is mandatory for the client in both situations, not merely allowed. The rule covers any tool parameter annotated with `x-mcp-header`, the schema keyword that SEP-2243 uses to declare custom mirrored headers. SEP-2243 is a Model Context Protocol proposal created 2026-02-04, now Final, and later changes belong to the current specification.